# Decision guide: how to test an MCP server during development

Someone building a Model Context Protocol (MCP) server in Python could write separate test scripts, connect the server to a full application, or use the MCP Inspector. The inspector is a browser-based tool built into the Python MCP SDK, and it tests and debugs the server in real time with no full application involved. The situations below are ones where it can stand in for the other two approaches.

| Your situation | What the MCP Inspector offers |
|---|---|
| A tool's implementation is still changing | Quick iteration with immediate feedback |
| You want to see how a tool handles unusual or bad input | Testing of edge cases and error conditions |
| One tool depends on another's effects | Verification of tool interactions and state management |
| Something is misbehaving right now | Real-time debugging |

**Does a multi-step workflow need a script?** The inspector can handle it, since tools can be tested one after another. A typical check is to modify a document with an edit tool such as `edit_document` and then immediately run a read tool such as `read_doc_contents` to confirm the change was applied.

**Will the second call see the first call's changes?** It will. Server state is maintained between tool calls in the inspector, so edits persist and the server's complete functionality can be verified.

The immediate feedback loop makes MCP server development more efficient and helps catch issues early.